**When a Managed Agents workflow fails, I figured I'd get an error event in place of the ended event. Instead I got both. Which do I trust?**

Both are expected, in that order. In Claude Managed Agents (beta), a workflow run that ends in error receives `workflow_run.error`, carrying the same error, ahead of its `workflow_run.status_ended`.

To learn how the run finished, use `workflow_run.status_ended`: it includes `workflow_run_id` and a `result`, and the `type` of that `result` says how the run ended. C# and Go name these `Result` and `Type`. Keep in mind that `workflow_run.error` has a second use, reporting a start that the server refused. These events reach the session's stream when the agent has dynamic workflows turned on.